**How the Zoom plugin's CRC reference is built and meant to be used**

The Conference Room Connector (CRC) reference in the Zoom plugin for Claude, `skills/rest-api/references/crc.md`, states that its endpoint methods and paths are generated from the `paths` object of the official Zoom API Hub. Its stated job is endpoint discovery and inventory. It directs readers to the `../examples/` folder for orchestration patterns and warns that this folder is not the canonical place to take path names from.